**Q: Can I put `best` in `availableModels` in a Claude apps gateway policy? I figured it would be a tidy way to allow the top model.**

Use `opus` in its place. The Claude apps gateway doesn't match `best` to any model, so the entry won't do what you want. In the `managed` block of `gateway.yaml`, write the policy like this:

```yaml
managed:
  policies:
    - match: {}
      cli:
        availableModels: [opus]
        enforceAvailableModels: true
```

`availableModels` is the policy's model allow-list. With an alias such as `opus` in the list and `enforceAvailableModels: true` in the same `cli` block, Claude Code sessions start on a listed model, and the Default option in `/model` resolves to it.